**Commit notes: reorganizing Claude clients around client-side fallback**

Our service uses client-side fallback, a beta Claude Platform feature. It is SDK middleware that takes a refused request and retries it on models we list. Three commits clean up how clients, state and parameters fit together.

**Commit 1: keep the state object for the life of a conversation.** The request handler passed no state object, so nothing remembered which model had answered earlier. Each new turn therefore went back to the first model. The handler now stores one state object per conversation and passes it with all of that conversation's requests.

**Commit 2: stop sharing state between clients.** The chat client lists three fallback models and the summary client lists one. A state object that had been used with the chat client was later handed to the summary client, and the SDK reported that the state's index is out of bounds. This error appears when a state was shared with a middleware whose fallback list is longer. The two clients now hold separate states.

**Commit 3: add a plain client for the `fallbacks` parameter.** The export job sets `fallbacks` on its request. On a client with the middleware, the SDK rejected this with an error that `fallbacks` isn't supported with the middleware. The error is raised before sending, because the parameter and the middleware serve the same purpose. We could have deleted `fallbacks` from the request. The job's owners wanted to keep the parameter, so it now sends from a client that has no middleware.